**Q: My Claude app flags support tickets as urgent or not urgent. The eval set has labeled examples of both kinds. Can't I just report the percentage it got right?**

A lone pass-rate is the wrong summary for that dataset. Once your eval has labeled positive cases (urgent tickets) and negative cases (the rest), avoid collapsing the grading into one number.

What you have is a classification task, and its natural metric family is the confusion matrix. That matrix sorts results by true label against predicted label: urgent tickets caught, urgent tickets missed, routine tickets wrongly flagged, and routine tickets correctly left alone. A single percentage blends the two kinds of mistake together. Keep overall accuracy, and report precision, recall, specificity and the false-positive rate separately beside it.